**I figured that adding a line of user text next to my tool output would start a new turn and refresh Claude's task budget. Right?**

That won't refresh it. In the Claude API's task budgets beta (header `task-budgets-2026-03-13`), the token budget covers one agentic turn. A user message containing `tool_result` blocks continues the current turn, because your client is resolving tool calls that belong to it. Extra content in the same message doesn't change that:

```json
{
  "role": "user",
  "content": [
    { "type": "tool_result", "tool_use_id": "toolu_01", "content": "<npm audit output>" },
    { "type": "text", "text": "Also check the Dockerfile." }
  ]
}
```

The Dockerfile check here runs within the existing turn and its budget. A new turn begins when a user message carries no tool results.